Sofia builds an MCP server that lets Claude reserve studio time at a music school. In testing, a reservation call fails partway, and she can't tell whether the booking was saved. She has been ending her failure messages with advice to call the tool again, and she wonders whether that advice fits this case.

It doesn't. When a failed MCP tool call might have changed data, the error message should tell Claude not to retry. Claude can't see the tool's code, so the message is its only clue about what happened. In version 2 of the MCP Python SDK, Sofia raises `ToolError`, which marks the result as failed and delivers her text:

```python
from mcp.server.mcpserver.exceptions import ToolError

raise ToolError(
    "The reservation call failed, but the booking may have been saved. "
    "Don't retry this call."
)
```